Scrolling through a thread, security engineer Ingrid notices that Claude tried to create a key in Google Cloud while investigating a deployment issue. The attempt failed with HTTP 403: "request blocked: this credential has restrict_credential_minting set, so Google's credential-minting endpoints are refused". A teammate wants to file it as a bug.

Claude Tag behaved as configured. The Google Cloud identity, connected through **Federated agent access**, was set up with **Block requests that mint new credentials** selected. Claude then sent a request that the block refuses, such as one that creates keys, tokens, or other credentials. The refusal is deliberate, and retrying won't help.

Ingrid asks whether the investigation needs that request at all. It doesn't, because Claude can finish the diagnosis without a new key. When Claude doesn't need the refused request, nothing has to change, so she leaves the connection as it is.